**Keeping a slash command manual-only**

Some Claude Code slash commands (reusable prompts stored as Markdown files) are meant to run only when a person invokes them by hand. For those, the author needs a way to stop programmatic calls from the SlashCommand tool. A single boolean in the command's frontmatter does this, and since it starts out false, the author has to turn it on explicitly. The plugin-dev plugin's command-development skill names the field `disable-model-invocation` and recommends writing `disable-model-invocation: true` for commands intended solely for manual use.